**I'm writing the client side for the email-agent demo and can't tell how the one-click buttons reach the browser. Do I poll an endpoint for them?**

No polling is involved in the v2 Actions specification of the email-agent demo (claude-agent-sdk-demos repository). The client receives action instances over WebSocket. An action instance is a one-click operation that the chat agent built from a template, with its parameters already filled in. The server-to-client message has this TypeScript shape:

```typescript
{
  type: "action_instances",
  actions: ActionInstance[],
  sessionId: string
}
```

Handle messages whose `type` is `"action_instances"` and render the entries of the `actions` array as interactive buttons. Each `ActionInstance` carries a `label` to show on the button and an optional `style` of `"primary"`, `"secondary"` or `"danger"`.